# One group too many can cut off a whole red team

After a reorganization, Tobias wants to give a large engineering group the same offensive-testing permissions his penetration testers hold in Claude Enterprise. Adding the whole group at once looks like the quickest route.

Those permissions come from the Cyber Verification Program (CVP), Anthropic's tiered program for verified security professionals. Two of its tiers, Red Team Access and Specialized Access, have a cap on the number of people. In Claude Enterprise, going over that cap turns the access off for everyone until the organization is back within it, so his existing testers would lose access too.

As an Owner or Primary Owner working in **Organization settings > Programs**, Tobias should check the total before he selects "Give access." For these two tiers, he can also add only people on the team named in the application.